The Twin is Pressmaster's name for its personalized knowledge model of a user. It builds up over time from interviews, voice recordings, uploaded materials and every interaction the user has with the platform. According to Anthropic's case study on Pressmaster, Claude reasons across the Twin to produce content that matches a user's facts and also that person's specific angle on those facts.